For a plugin that mixes domain knowledge, actions the user starts and integration with an external service, the create-cowork-plugin skill in Anthropic's knowledge-work-plugins GitHub repository supplies its standard, skills-plus-MCP template. Three skills are included: `coding-standards`, `review-changes` and `fix-lint`. The MCP configuration is a `.mcp.json` file placed at the plugin root. In `example-plugins.md` this sample carries the description "Enforce coding standards with reviews, linting, and style guidance" and the name `code-quality`.